Fixing `tls handshake failed` on the proxy of an MCP tunnel (Claude Platform, research preview) takes three verifications, since the message is logged when Anthropic rejects the proxy's certificate during inner TLS, the TLS connection from Anthropic to the proxy. Confirm each of these:

- The server certificate is still within its validity period and has not expired.
- Its Subject Alternative Name matches `*.<tunnel-domain>`.
- The certificate authority (CA) that signed it is registered with Anthropic for this tunnel.